When a Flutter app is finished with a Zoom Video SDK session, it has two things left to do, in a set order: exit the session first, and run cleanup second. This is how the partner-built Zoom plugin, part of the knowledge-work-plugins repository Anthropic keeps on GitHub, ends its recommended workflow for Flutter integrations. The call that exits the session ahead of cleanup is `leaveSession`.